Puppeteer MCP is listed in the claude-automation-recommender skill, part of the Claude Code Setup plugin, as best for headless browser automation and web scraping. It is an MCP (Model Context Protocol) server, meaning it connects Claude to an external tool. The skill gives three cases for recommending it: generating PDFs from HTML, as in report generation; web scraping tasks, such as data extraction; and headless testing, as in CI environments.